A range of up to 31 days is the most that one analytics breakdown can cover in the Claude government organization admin portal. You enter it in the **First day** and **Last day** fields, choose values for **Group by**, **Each row covers**, and **Sort by**, and finish with **Apply**. These controls belong to the **Breakdown** tab of the **Analytics** page, a beta feature.